**Launch checklist: who owns each safeguard of a Claude desktop agent**

Five safety steps apply before a driver for the computer toolset (beta, Claude Python and TypeScript SDKs) touches any machine that isn't disposable. The driver is your class that moves the mouse, types, and captures the screen. Only one step is applied by the SDK, and only through a callable that you provide.

| Step | Carried out by |
| --- | --- |
| Isolate the desktop | You |
| Gate actions with real effects | The SDK, through your `confirm` callable |
| Keep terminals, run dialogs, and launchers away unless the task needs one | You |
| Refuse bad input | You |
| Distrust what's on the screen | You |

"You" means your driver and your deployment. The security considerations for the computer use tool hold on top of these steps.

**Infrastructure**
- Does every session get its own minimal-privilege container or VM?
- Is it free of credentials and host mounts?
- Are the installed applications limited to those the task needs?
- Does the process that calls the Claude API run outside it?

**Driver**
- Are `duration`, `repeat`, and `scroll_amount` bounded in your own code? The SDK sets no limit on them.
- Does an off-screenshot point, a multi-minute `wait`, or a very large `repeat` or `scroll_amount` end in a `ToolError` (raised in Python, thrown in TypeScript)? Moving the value into range is the wrong response. A shifted point, for example, would click a spot that Claude didn't choose.

**Approval**
- Does `confirm` work from a list of tools to ask about? If so, it approves all the others, future additions included.
- If the agent must fail closed, does `confirm` pass only `screenshot`, `zoom`, `cursor_position`, and `wait`, which have no effect on the desktop, and send every other tool to a person?